**Q: To stop a 400 with `computer_toolset_20260801`, I deleted our fine-grained streaming beta header. No errors now, but did I lose something?**

Yes. Removing the header was right, since a request that pairs `fine-grained-tool-streaming-2025-05-14` with the computer use toolset returns a 400 error. Deleting it is only half the job, though. Without a replacement, fine-grained tool streaming switches off and the Claude API gives no error to tell you.

The replacement is a per-tool field. Set `eager_input_streaming: true` on each user-defined tool, meaning the tools that you define yourself, that needs fine-grained streaming. Tools that don't need it can go without the field.